**I was hoping to diff path patterns on our Claude Tag domain entries using Activity Feed events. Where's the text?**

It isn't there. Claude Tag's credential events and rule events never contain the text of a path pattern or path prefix, and they never contain a secret. A rule here is a domain entry, or the hosts and paths that get a Bundle credential. To see the current text, read the domain entry or the credential; a read-only credential's paths appear only in claude.ai.

Expect even less detail if your organization uses a customer-managed encryption key or couldn't be checked for one. The events keep their IDs, but `updated_fields`, `hosts`, `methods`, and similar fields are empty regardless of the change. The Claude Tag API is in beta for Claude Enterprise organizations.